**Q: We already run an organization-wide Claude Approvals policy. I want earlier approvals to stop counting when a push touches `REVIEW.md`. I'll just add that rule to each repo's own policy file, okay?**

Put it in the organization policy instead, the `.claude/approvals.yml` kept in your config repository. If you add the rule to a repository's policy file, it can replace a stricter organization rule, which would loosen review on the protected files, the ones that control how pull requests are reviewed.

In the organization policy, leave out the `reuse` key, mark the rule `nested: inherit`, and write `org:` patterns:

```yaml
  - purpose: "Earlier approvals stop counting when a push changes REVIEW.md."
    paths: ["org:*/REVIEW.md"]
    nested: inherit
    verdict: { claude: comments, seats: 1 }
```

With `inherit`, a pull request has to meet both this rule and the repository's rules. It works once that policy is enforced.